**Q: Did Claude beat the other models on every kind of query when Kepler compared them?**

No. Kepler, the startup behind the research platform Kepler Finance, benchmarked all frontier models and found that they performed comparably on straightforward queries. The gap appeared on long, multi-step plans with interdependencies, where all but Claude started taking shortcuts or losing track of constraints by the fourth or fifth step. CEO Vinoo Ganesh said, "On our workloads, Claude was the model that consistently held the plan together," and that other models "would start strong and then quietly drop a constraint by step five." These are Kepler's own findings, reported by Anthropic on April 30, 2026. The article doesn't name the versions benchmarked, though it says Kepler's pipeline used Opus 4.7 for complex reasoning.